**Q: How do I tag a Claude Code session so that my self-hosted `spawn-runner` hook can tell it apart from others?**

Claude Code 2.1.328 (November 19, 2026) added two self-hosted runner options for this, one on each side.

To label the session, pass this option to `claude --environment`:

```
--metadata key=value
```

To get labels to the hook, use `--hook-label` on the orchestrator command, `claude self-hosted-runner orchestrator`. It hands chosen session labels to the `spawn-runner` hook.

The first option attaches a label to a session as a key and a value. The second is set on the orchestrator and is how you choose which session labels the `spawn-runner` hook is handed.